Billing-related errors gained new codes in the Anthropic TypeScript SDK on 2026-11-17. Linked billing refusals received error codes of their own, messages received `contract_spend_limit_reached`, and `user_profile_billing_not_authorized` was added too. All of these shipped in version 1.10.0, which also introduced support for a request parameter named `billing_policy`; that support was released as a beta.